How much room is left above the baseline, how small a gain would still matter to you, and how large a difference could chance alone produce? Answer these from the baseline run, at its real number of reps (repeated runs), before tuning a Claude-powered app with `/claude-api hillclimb`. The room left, ceiling minus baseline, is called headroom. The gain that matters is the smallest improvement you would act on. The chance-sized difference, computed on the target metric as the paired-difference confidence-interval half-width for the present n cases × R reps, is the noise floor.